**I assumed Claude's voice mode was a paid, phone-only perk. I'm on the Free plan and mostly use a laptop. Am I out of luck?**

No, both assumptions are mistaken. Voice mode, the feature for speaking with Claude and hearing it answer, is offered on every plan: Free, Pro, Max, Team, and Enterprise. It runs on Claude Mobile for iOS and Android, on Claude Desktop, and on the web, so your laptop qualifies.

Keep two things in mind. The feature is still in beta, and although it works on all of those platforms, it is built to work best from your phone.